Fast mode has two exclusions on Claude Platform that matter when planning a workload. The setting `speed: "fast"`, which buys up to 2.5x higher output tokens per second at premium pricing, is not available with the Batch API. It is also not available with a Priority Tier commitment. Where fast mode is supported, it is set on a Messages API request or on a Managed Agents agent's model object.